A two-person team runs a recipe-planning website. Many of their visitors already have a Claude account, and the team would like those people to get in with one click instead of inventing yet another password. Sign in with Claude fits this goal: the application sends the user to `auth.claude.com`, where they sign in to Claude and approve the app, and the application's back end then creates or links an account for them.

The team should weigh the feature's status before scheduling a launch around it. Sign in with Claude is a Beta Service, meaning prerelease software provided under the developer's agreement with Anthropic, such as the Commercial Terms of Service, and the Service Specific Terms. Endpoints, parameters and behavior can change while the beta lasts, and it might not be suitable for production use.